When a Zoom Meeting SDK Web app has trouble with gallery view or with performance, the cause in many cases is that cross-origin isolation is missing. That diagnosis comes from the partner-built Zoom plugin, a Claude plugin for planning, building and debugging Zoom integrations, published in the GitHub repository anthropics/knowledge-work-plugins. The plugin states it in a Meeting SDK Web reference titled "Web: SharedArrayBuffer and Gallery View". The claim covers many such issues, not all of them.